**Translate this federation rule into English?**

*Inherited this Claude Workload Identity Federation config for AWS. What does it grant?*

```json
{
  "name": "prod-inference",
  "issuer_id": "fdis_...",
  "match": {
    "subject_prefix": "arn:aws:iam::123456789012:role/inference-worker",
    "audience": "https://api.anthropic.com"
  },
  "target": { "type": "service_account", "service_account_id": "svac_..." },
  "workspace_id": "wrkspc_...",
  "oauth_scope": "workspace:developer",
  "token_lifetime_seconds": 600
}
```

The rule, named `prod-inference`, applies to tokens from the federation issuer in `issuer_id`. It matches when the token's `sub` claim identifies the IAM role `inference-worker` in account 123456789012 and the audience is `https://api.anthropic.com`. A matching caller is mapped to the Anthropic service account named in `target`, in the workspace given by `workspace_id`. The scope is `workspace:developer`, and the token lifetime is 600 seconds, or ten minutes.